The `name` field of a marketplace's `marketplace.json` file supplies the marketplace name that Claude Code expects after `@` when you install a plugin. A marketplace is a catalog of plugins defined in a repository's `.claude-plugin/marketplace.json`. The two commands identify it differently:

```
/plugin marketplace add <owner>/<repo>
/plugin install <plugin>@<marketplace-name>
```

The first takes the repository, and the second takes the value of `name`. Third-party marketplaces aren't reviewed by Anthropic, so read "Plugin security and trust" before adding one.